**`register` in the sample `AuthSystem`**

`register`, in the sample `AuthSystem` class from Anthropic's guide "Scaling agentic coding across your organization", works in a fixed order. Input is validated first: email format by regex, a matching password confirmation and password strength. Duplicates are rejected next with "Email already registered". Hashing the password and creating the user come last. A valid password has at least 8 characters, including an uppercase letter, a lowercase letter, a digit and a special character from `@$!%*?&`.

```python
self._validate_registration_input(email, password, confirm_password)

if self.db.user_exists(email):
    raise ValidationError("Email already registered")

password_hash = bcrypt.hashpw(password.encode('utf-8'), bcrypt.gensalt()).decode('utf-8')
user_id = self.db.create_user(email, password_hash)
```